The `fallbacks` parameter is how server-side fallback is requested on Claude Platform. It is not available on the `bedrock-mantle` endpoint of Claude in Amazon Bedrock, which serves the Messages API at `/anthropic/v1/messages`. Applications on this endpoint aren't left without a fallback option: the replacement is the client-side fallback pattern, which should be used in place of `fallbacks`.